**claude-tag-oncall**

The claude-tag-oncall plugin, one of the plugins in the GitHub repository anthropics/claude-tag-plugins, provides oncall support for @Claude (Claude Tag) in Slack. It covers five areas of oncall work: alert triage, incident investigation, sitreps (situation reports), postmortems and rotation handoff. The repository describes it as "Oncall for @Claude in Slack".